**Q: Doesn't the Claude API automatically retry on another model when a safety filter trips? I was counting on that for my Claude Haiku 5.5 pipeline.**

Not for this model. Claude Haiku 5.5 has no server-side fallback, so nothing on Anthropic's side passes a refused request to a different model for you. What you do get is a signal: Claude Haiku 5.5's safety classifiers can end a response with `stop_reason: "refusal"`. Your pipeline should check `stop_reason` on each response and treat `"refusal"` as its own outcome, separate from a normal completion. Any follow-up step, such as logging the item or flagging it for a person to review, has to live in your own code.